Idempotency, meaning that repeating a request has the same effect as sending it once, is absent from Datadog's write endpoints. The Datadog API reference in the `datadog-api` skill of Anthropic's claude-tag-plugins repository states that none of the write endpoints are idempotent, and it gives two cases: posting an event twice or creating a monitor twice creates two. Its recommendation is to check for existence first if a retry is possible.